Knowing which lever to reach for when an agent forgets is the declared goal of one Anthropic workshop on Managed Agents. It offers two such levers and introduces them in order: a memory store, for keeping information across sessions, and the Dreaming Service, which lets the agent improve from its own past transcripts. Both are added to an agent that starts out amnesiac across sessions. The workshop is "Agents that remember", from Code with Claude 2026.